**On-demand compaction (beta) and existing compaction schemes**

On-demand compaction is the Claude API beta `compact-2026-09-04`. Without it, keep-tail and background compaction have no append-only client-side form, where append-only means earlier history is not changed and preserved `thinking` blocks keep passing the prefix check. A compaction rewrite is nonetheless optional. A product may measure the scheme it already has, choose `error` or `drop_block` for `prefix_mismatch_behavior` (beta `thinking-binding-controls-2026-08-01`), and record the decision.